Priya runs platform engineering at a media company and wants one open-source system to decide which employees reach which Model Context Protocol (MCP) servers, instead of wiring two products together. The MCP Enterprise-Managed Authorization extension needs two roles besides the client: an identity provider that issues an ID-JAG (Identity Assertion JWT Authorization Grant), and an authorization server that accepts it and returns an access token. One product can fill both roles.

Athenz fits. It is open source and rated Available, meaning in a production release with no pre-release label, for both issuing and accepting ID-JAGs. Its ZTS component does both jobs: ZTS issues ID-JAGs through token exchange, and it accepts them through the JWT bearer grant, `urn:ietf:params:oauth:grant-type:jwt-bearer`. Implementations track different revisions of the IETF ID-JAG draft, so Priya checks which one Athenz targets.